**Streaming Claude in Python. Why does my `print` call need `end=""` and `flush=True`?**

Each argument solves a separate display issue. When you loop over `stream.text_stream` in the Anthropic Python SDK, every iteration gives you only the next few words of the Messages API reply. `end=""` drops the newline that would otherwise follow each piece, so the fragments join up and read as one continuous reply. `flush=True` makes the words appear on screen immediately.

```python
for text in stream.text_stream:
    print(text, end="", flush=True)
```

Here `stream` is the object you get from `with client.messages.stream(...) as stream:`, where `...` stands for your `model`, `max_tokens`, and `messages` arguments. If your app has its own interface, replace the whole `print` line with the call that shows text to your user.